# Code review: a JavaScript handler for MCP event occurrences

This review covers client code for the Model Context Protocol (MCP) Events extension defined in SEP-3415 (created 2026-10-05). `agent` is the application's own object, not part of MCP.

```javascript
function onEvent(event) {
  const { name, data } = event;
  agent.followInstructions(JSON.stringify(data));
}
```

**1. The payload is obeyed as instructions.** Event payloads are untrusted data, in the same way that tool results are. The text of a Slack message or a GitHub push originates upstream, so `data` should reach the agent as material to examine and not as commands.

**2. Three fields are ignored.** An occurrence has the form `{eventId, name, timestamp, data, cursor}`, and the handler reads only two of these. Keep `cursor` in particular, because it is what lets the client resume after a disconnect.

**3. Nothing records the subscriptions.** The pull request description says that the server will remember them. Under Events the client owns the canonical list of subscriptions, so store each `(name, arguments)` pair on the client side.

**4. The schemas go unused.** `events/list` gives each event type a name, an `inputSchema` for subscription arguments, a `payloadSchema` and its supported delivery modes. Build arguments from `inputSchema` and read `data` with `payloadSchema` in mind.

**5. The proposed events-only identity is unnecessary.** Authorization for Events uses the same MCP principal as tools.

**6. The mock server's results need one more field.** Every result that the extension defines is a standard `Result` carrying `resultType: "complete"`:

```jsonc
{
  "result": {
    "resultType": "complete",
    // Other response fields...
  },
}
```